Mei builds a refactoring assistant with the Claude Agent SDK and added an undo button that should roll files back after a bad edit. Pressing it produces `No file checkpoint found`, and a teammate's branch shows `ProcessTransport is not ready for writing` instead.

Both errors belong to file checkpointing, the Agent SDK feature behind file rewinding. The same family includes `File rewinding is not enabled`, checkpointing options that the SDK does not recognize, and user messages that arrive without UUIDs. Although `ProcessTransport is not ready for writing` sounds like a CLI process fault, it is handled with the checkpointing problems. Because these symptoms are tied to a feature, Mei finds their fixes in the troubleshooting section of the file checkpointing page rather than among the general CLI startup and process exit errors.